# Design note: two Claude Code settings that read JSON from your command

`awsCredentialExport` and `customHeadersHelper` both tell Claude Code to run a command you supply and read JSON from its output. They solve different problems, and one can't stand in for the other.

```json
{
  "awsCredentialExport": "/bin/generate_aws_grant.sh",
  "customHeadersHelper": "/usr/local/bin/gateway-headers.sh"
}
```

**Purpose.** `awsCredentialExport` lets Claude Code call Amazon Bedrock with credentials kept outside your `.aws` directory. Left unset, as it is by default, Claude Code relies on the ambient AWS credential chain. `customHeadersHelper` serves a gateway that wants a short-lived token in an extra HTTP header.

**Output.** The AWS command prints credentials in the `aws sts` output shape or in the flat `aws configure export-credentials` shape. The headers command prints a JSON object of string values, such as `{"X-Workspace-Token": "abc123"}`.

**Availability.** Any settings file can hold `awsCredentialExport` as a shell command string. `customHeadersHelper` goes in user or managed settings, needs Claude Code v2.1.341 or later, and is ignored by sessions whose provider comes from Claude Desktop's configuration or the Enterprise Admin Console.

**Isolation.** Exported AWS credentials are scoped to Claude Code's own Bedrock client. That scoping does not remove ambient credentials from the shell commands Claude runs, which can still see them.

**No preliminary check.** Claude Code always runs a configured `awsCredentialExport` command, whether or not the ambient credentials work. This separates it from `awsAuthRefresh`, which runs only after a credential check fails. Choose `awsAuthRefresh` when your refresh flow writes to `.aws`, and `awsCredentialExport` when it prints credentials.